**`MockTicketingMerchant`**

`MockTicketingMerchant` in `api/mock_merchant.py` is the `MerchantBackend` of the entertainment example (ACME Tickets) in anthropics/commerce-agents. It is built over the same ticketing engine that the storefront backend uses. Stock is the open count, and a restock releases held seats through `add_capacity`. Price moves keep the fee lines fixed. Pausing a tier raises `ChangeNotApplicable`.